A static-site host offers a "check my links" button. Its Python handler already knows the job when the button is pressed, yet it opens a Claude session, waits for the reply, and then makes another request to state the task.

Claude Managed Agents can collapse the two steps. `client.beta.sessions.create(...)` accepts `initial_events`, a list of events processed in order at creation. Passing one `user.message` beside the required `agent` and `environment_id` delivers the first task with no separate send call:

```python
session = client.beta.sessions.create(
    agent=AGENT_ID,
    environment_id=ENVIRONMENT_ID,
    initial_events=[
        {"type": "user.message", "content": [{"type": "text", "text": "Find broken internal links."}]},
    ],
)
```

The agent must already exist, created through `agents.create()`. Because the list is non-empty, the agent loop starts in this call and the session comes back in `running`. The create response does not echo the message.